Rosa runs a small bookkeeping practice and wants an AI assistant that can work on pages in her browser instead of having her copy text into a chat window. She also has a nephew who helps with her scripts from a terminal, and she wonders whether the same tool would work for him.

Claude in Chrome, Anthropic's browser extension, fits both cases as long as each of them has a paid plan. It is offered on Pro, Max, Ultra, Team, and Enterprise. There are three places to use it: the Chrome side panel, Claude Cowork, and Claude Code. Rosa can work from the side panel, while her nephew can reach it through Claude Code. On an Enterprise plan, an owner has to enable Claude in Chrome and Cowork in the cloud before the side panel runs as a Cowork session.